**Storing an API key for an MCP server in a vault**

When an MCP server accepts an API key or personal access token as a bearer token, that value goes in `auth.token`, with the server's address in `auth.mcp_server_url`. A readable `display_name` and string pairs in `metadata` may be added. Setting `auth.type` to `"static_bearer"` makes it a static bearer credential, created through the Claude API's beta Managed Agents endpoint POST `/v1/vaults/{vault_id}/credentials`.

```json
{"auth": {"type": "static_bearer", "token": "bearer_exampletoken", "mcp_server_url": "https://example-server.modelcontextprotocol.io/sse"}, "display_name": "Example credential", "metadata": {"environment": "production"}}
```